"Claude Code Advanced Patterns: Subagents, MCP, and Scaling to Real Codebases" is an on-demand webinar from Anthropic. Its intended viewers are developers who have finished their first tasks with Claude Code and already know how to give it context, review its output, and land a commit. The session deals with what comes after that stage, namely the patterns that distinguish teams who use Claude Code occasionally from teams who have made it part of how they ship every day.